**Troubleshooting: parallel analyses come back with different layouts**

*Applies to:* the Python parallelization sample in the Claude Cookbook notebook "Basic workflows" (December 19, 2024), which demonstrates a concept and is not production code. Its `parallel()` helper sends one prompt with each of several inputs through concurrent LLM calls:

```python
def parallel(prompt: str, inputs: list[str], n_workers: int = 3) -> list[str]:
    with ThreadPoolExecutor(max_workers=n_workers) as executor:
        futures = [executor.submit(llm_call, f"{prompt}\nInput: {x}") for x in inputs]
        return [f.result() for f in futures]
```

*Symptom:* the results use different headings and different time ranges, although the prompt never changed.

*A recorded case:* the notebook's own sample output had this variation. The Customers and Suppliers analyses were organized under high and medium priority headings, whereas the Employees and Investors analyses used "Priority 1", "Priority 2" and "Priority 3". Timelines diverged too. "Short-term" meant 3-12 months for Customers, 0-3 months for Employees and 0-6 months for Investors. This describes one recorded run, and the example's code names no model.

*What to check first:* read the formatting request in the shared prompt. In the notebook it is: "Analyze how market changes will impact this stakeholder group. Provide specific impacts and recommended actions. Format with clear sections and priorities." Every group receives this text unchanged, but "clear sections and priorities" fixes no heading names and no month ranges. Both heading styles satisfy it.

*What to check next:* look for a step that reconciles the results. The example has none. `parallel()` hands back one separate analysis for each input, ordered like the input list (Customers, Employees, Investors, Suppliers), and the example prints them consecutively without merging or synthesizing them. Each call also sees only the prompt and its own input, so no analysis has another's layout to copy.